# Troubleshooting: a Claude Code mod dropped a prompt, but Claude still received it

A mod is Claude Code plugin code, shown here in JavaScript, that registers event handlers called hooks with `on(eventName, handler)`. Each hook receives the mods API `$`, the event `e`, and `next`, which passes the event down the chain.

**What a working drop looks like**

```javascript
on('prompt.submit', async ($, e, next) => {
  if (e.text.includes('TODO')) return { drop: 'Replace the TODO placeholder first' }
  return next(e)
})
```

The hook returns `{ drop }` and never calls `next` for that prompt. The text goes back into the user's prompt input, and the user sees `Prompt dropped by a hook:` and then the reason. If the prompt reached Claude anyway, check these causes, which are examples and not a complete list.

**The error mentions `a drop after its next() was answered`.** The hook called `next(e)` first, which let the prompt through, and returned `drop` afterward. At that point the hook fails and the prompt isn't recalled. Move the decision ahead of the `next` call.

**The hook crashed or ran too long.** When a `prompt.submit` hook throws or times out before reaching `next`, Claude Code skips it and sends the prompt. If a failure should block the prompt, add a `.catch` handler to the hook.

**The prompt was the `/command` of a forked skill.** For a skill declared with `context: fork`, `prompt.submit` hooks don't run on its command, so there was nothing to drop it. Handle `command.run` instead, and return `{ text: 'the reason' }` without calling `next`.